**Q: MCP server, MRTR retry comes in as malformed JSON. What do I return?**

Return a JSON-RPC error response. Under the Multi Round-Trip Requests (MRTR) pattern in Model Context Protocol specification version 2026-07-28, where a server requests extra input and the client retries with it, protocol errors SHOULD be reported as a JSON-RPC error carrying an appropriate error code and message. Malformed JSON counts as a protocol error, and so do an invalid schema and an internal server error. A well-formed retry that merely leaves out information your server needs is a different situation. There the server SHOULD send a new `InputRequiredResult`, the response that requests more input, instead of an error.